**We're choosing how to roll out Claude Code and want the sessions retrievable through the Compliance API. Which setups break that?**

Three setups fall outside the Compliance API's coverage. Claude Code usage is left out when it's authenticated with a Claude Console Developer API key, when it's run through any cloud platform, or when it happens in a Claude Code cloud session, which executes on cloud infrastructure instead of the user's machine. Cloud sessions have one exception: the remote session endpoints return a Claude Code cloud session when it belongs to a project in the new projects experience, and only then. The other two cases have no such exception.